# Plan review: finding collaborators with Claude's ClinicalTrials.gov connector

A principal investigator drafted a plan for finding lung cancer research partners through the ClinicalTrials.gov connector, which gives Claude access to the ClinicalTrials.gov clinical trial registry. A colleague's comments follow each item.

**Draft item 1: "List every lung cancer trial, then sort out the useful ones by hand."**

*Comment:* Put the limits in the request. `search_trials`, the connector's primary discovery tool, finds trials by condition, by intervention (the drug or treatment name), by sponsor and by location at the city, state or country level. It also takes a recruitment status, such as RECRUITING or COMPLETED, and a development phase from PHASE1 through PHASE4.

**Draft item 2: "Repeat the search for each alternative term."**

*Comment:* `search_trials` supports medical synonym expansion, and it accepts Boolean operators for combining terms.

**Draft item 3: "Copy investigator names out of the trials we find."**

*Comment:* A dedicated tool covers this. `search_investigators` identifies principal investigators and research sites conducting trials in a therapeutic area, and returns names, roles, institutional affiliations, facility locations and associated trial information. Site selection and investigator verification are its purposes.

**Draft item 4: "Only the investigators need this connector."**

*Comment:* Principal investigators and site coordinators do use it to find collaborators, learn which sites are most active in a disease area and verify track records. Clinical research coordinators, trial recruiters and research navigators are a fit as well. They screen institutional patient populations for eligibility and locate recruiting studies for referral programs, with prompts like "Find recruiting Phase 3 diabetes trials with HbA1c eligibility criteria between 7-10% for our Boston research site".